**Q: The skill recommendations I'm getting from legal-builder-hub don't really match my work anymore. What do people usually adjust?**

Start with your practice profile, the configuration that records what kind of legal work you do. The cold-start-interview skill of the legal-builder-hub plugin, in Anthropic's anthropics/claude-for-legal repository, says that "if recommendations feel off, the profile is usually the fix." According to that skill, three settings are most commonly tweaked later. One is your watched registries, where you add or drop sources of community skills. Another is your update preference, notify vs. manual. The third is the scope of your practice profile, where you add an industry or a second practice type as your work shifts.